Observing Claude Code's tool calls without interfering with them comes down to recording inside the `tool.call` hook and handing each call onward every time:

```text
next(e)
```

Sorting the recorded work into turns relies on two further hooks, `turn.start` and `turn.complete`, with subagent turns skipped. A mod author looking for a worked example of both patterns can find them in Replay Theater, the plugin in the anthropics/claude-code-playground repository that replays the last turn's file edits.